**Detaching a workspace from a service account in the Claude API**

Taking a workspace away from a service account through the Claude API means naming both in the path of a DELETE request, first `{service_account_id}` and then `{workspace_id}`:

```
DELETE /v1/organizations/service_accounts/{service_account_id}/workspaces/{workspace_id}
```

An Admin API key is not accepted for this call; it must be authenticated with an OAuth access token that has the `org:admin` scope. Among the organization endpoints, this one is called "Remove Workspace From Service Account".